Three result markers on an extracted record show which validation ran. `range_flag` comes from testing `value` against `[min, max]` and `unit` against `check.unit`, the `range` kind. `date_ok` comes from the `date` kind, which verifies that the value parses as a date. `check_ok` comes from a `pattern` or `enum` match. A field with an unlisted kind or without any `check` receives no such marker. These rules belong to the validation step of clinical-note-extract in Anthropic's anthropics/healthcare repository.